Yoni Assia, founder and CEO of the trading and investing platform etoro, advises engineers who think their codebase is too old or too regulated to start small with Claude. "Start with one real bottleneck," he explained in Anthropic's etoro case study. "Give Claude the relevant context, ask it to map the system, propose changes and write tests, then let engineers review, approve and own the result."